**For a fair bake-off, shouldn't I send the identical prompt to both vendors? Ours has been through dozens of revisions on OpenAI.**

An identical prompt can tilt the result. After that much revision, it is likely tuned to OpenAI specifically, which can affect the output quality you see from Claude. The OpenAI SDK compatibility layer lets you reach the Claude API with a few code changes (base URL, API key and model name), but a request that runs cleanly doesn't mean the wording suits Claude. Anthropic suggests reworking a heavily adjusted prompt for Claude, using its Prompting best practices guide. Consider preparing a Claude version of the prompt with that guide and including it in the comparison.